A Claude Code champion, the engineer who promotes Claude Code among teammates, serves as the warm introduction rather than the onboarding program. Once a colleague moves from "should I try this" to "how do I become effective with it," the champion points them to two official pages: Quickstart and Common workflows. Those pages contain short sections on features that are useful but difficult to discover on one's own.